"Before: 14 seconds. After: 11 seconds." That was the whole update a developer posted about a voice-ordering backend for a pizza chain, built on the Claude API. His manager asked whether that came from three orders or three hundred, and whether it would repeat. The update couldn't say.

A before-and-after result for a Claude API latency change should state how many tasks and how many runs stand behind it. Latency moves with traffic load and time of day, so readers need those counts to judge how far to trust the gap. A single run is only indicative, and the write-up should say so plainly.

His revised update gives the two timings, then adds that they cover forty test orders in one run and are indicative. For a firmer figure he repeats the runs, including the current setup twice to see the noise.